**Worked example: NCR-2026-0141 in the Quality Register**

The quality register record contract in Anthropic's claude-for-manufacturing plugin illustrates its fields with nonconformance report `NCR-2026-0141`, shown after the `ncr-writeup` skill and then the `root-cause-capa` skill have run. This is an excerpt:

```yaml
record_key: Fairview_NCR-2026-0141
ncr_ref: NCR-2026-0141
site: Fairview
customers: ["Example Hydraulics"]

approval_state: approved
escape_clock: 2026-08-14T09:20:00-04:00
escape_clock_unknown: false
owner: "Priya Raman"
due_date: 2026-08-14

eight_d_step: "D5 drafted; D6 and D8 placeholders"
leading_cause: "Candidate: bar stock from heat H-4140-2291 out of straightness spec"
supplier_caused: true
```

The key joins site and NCR reference in the pattern `<site>_<ncr_ref>`. It is the `ArtifactData` document key in `ncrs`, so running again on this NCR overwrites the same document.

`approval_state` was copied from the NCR when the row was written; its other possible values are `draft` and `rejected`. `customers` names the affected customer from containment and would be an empty list had no parts reached one.

The escape clock is the NCR's `notification_deadline`. Had parts reached the customer with no computable window, the clock would be null and `escape_clock_unknown` true. With no escape at all, the clock would also be null. The `due_date` matches the clock because the next committed date is the escape clock first and a customer-stated 8D due date after that. A null there reads *no due date*, never overdue. The owner was named in the run rather than guessed, and a null owner reads *unassigned*.

The last three lines come from the 8D investigation drafted by `root-cause-capa`. `eight_d_step`, null until an 8D exists, names the last discipline drafted, and the cause is worded as a candidate. A fourth investigation field, `effectiveness_check_due`, stays null until a date is committed.